# How to draw plan usage meters from a `/usage` report (TypeScript Agent SDK)

This procedure turns the rows in `rate_limits.limits` into a meter display. The rows belong to `SDKUsageReport`, the structured `/usage` report found as `usage_report` on the `SDKAssistantMessage` that delivers a `/usage` result. You need Agent SDK v0.3.273 or later to import the type, and its shape may change because it is experimental.

1. **Group the rows.** Place each row under its `group`, such as `session` or `weekly`, and keep the server's order.
2. **Identify each meter.** Use `kind`, the server's meter kind, such as `session`, `weekly_all` or `weekly_scoped`. Never classify a row by a label.
3. **Fill the bar.** `percent` is the share of the window used, from 0 to 100.
4. **Show the reset.** `resets_at` is an ISO 8601 timestamp for when the window resets, and it can be `null`.
5. **Name scoped rows.** The optional `scope` says whether a row is for a `model` or a `surface`, with the server's `display_name` label.
6. **Color the bar.** `severity` is the server's reading for the color, such as `normal`, `warning` or `critical`.
7. **Pick the headline.** A single-value indicator shows the row whose `is_active` is `true`, which the server picks.

```typescript
import type { SDKUsageReport } from "@anthropic-ai/claude-agent-sdk";

function printMeters(report: SDKUsageReport) {
  const rows = report.rate_limits?.limits ?? [];
  for (const row of rows) {
    const label =
      row.scope?.model?.display_name ?? row.scope?.surface?.display_name ?? "";
    console.log(row.group, row.kind, label, row.percent, row.resets_at, row.severity);
  }
  return rows.find((row) => row.is_active);
}
```

Before Agent SDK v0.3.277, the type declared `severity` and `is_active` as optional and nullable, and a row could arrive without them. Code that supports those releases needs a fallback for steps 6 and 7.